**Can I script sharing one of our organization's plugins with a colleague? The shares URL just 404s.**

Shares do not apply to that plugin. In the Claude Enterprise Plugins API, a share is a grant that a member makes on a plugin they own. Organization-owned plugins have none, so `GET /v1/organizations/plugins/{plugin_id}/shares` responds with `404` for them. Access to an organization-owned plugin is controlled through installation settings, set for the whole organization or for a group.

Even on a member-owned plugin, scripting a share is not possible, because this API only lists shares and cannot add, edit or remove them. Listing requires the `read:plugins` scope, and a member-owned plugin that its owner has never shared gives back an empty list.